**`beta_` types and their headers**

`anthropic_beta_agent`, `anthropic_beta_vault` and every other `beta_` type in the Anthropic Terraform provider call a beta API. A beta header that all calls to that API need is sent by the provider with no configuration on your part. Any additional header, such as one required by a single argument, is yours to list in the type's `betas` argument. Not every type has that argument.